Claude Docs and Claude Sheets stay behind when a personal Claude account migrates to a Team or Enterprise organization. Any doc or sheet worth keeping should be exported before the migration starts, because the personal account closes afterward and can't be opened or exported from. A doc offers four export formats: Word, PDF, Markdown, or Google Docs.